A radio station's agent books ad slots by operating on-screen software and asks a second model for guidance. Changing only the main model from Claude Fable 5.1 to Claude Fable 5.2 on the Claude API produces 400 `invalid_request_error` responses.

Two tool changes explain it.

**Computer use.** Claude Fable 5.2 rejects the earlier `computer_20251124` tool on every platform except Amazon Bedrock. The replacement is the `computer_toolset_20260801` toolset.

**Advisor tool (beta).** The executor is the model doing the work, and the advisor is the one it consults. A Claude Fable 5.2 executor accepts only Claude Fable 5.2 or Claude Mythos 5.2 as advisor, so set the advisor tool's `model` to `claude-fable-5-2` or `claude-mythos-5-2`. That is an edit to `tools`, so apply it in new conversations to avoid a 400 error from resending earlier thinking blocks.